**`modelsUsed` in `Agent` tool output (Python Agent SDK)**

`modelsUsed` is a list of model names that can appear on both the `completed` and `async_launched` variants of the built-in `Agent` tool's output. It records the models the subagent used, in order, and collapses consecutive repeats into a single entry. Claude Code sets it only if the model was swapped mid-run, so a run that stayed on one model has no such list. The field requires Claude Code v2.1.212 or later.

```python
def model_history(result: dict) -> list[str]:
    return result.get("modelsUsed") or []
```